**Worked example: three failures during a Summer Sale autofill**

Suppose Claude is running the canva-creator skill from Anthropic's small-business plugin for a business owner with a Canva Enterprise account. It uses autofill, the Canva Connect API operation that fills a brand template's variable fields to create a new design:

```
POST /autofills
{
  "brand_template_id": "<template_id>",
  "title": "Summer Sale — Post 1",
  "data": {
    "Headline": { "type": "text", "text": "Summer Sale: 30% off candles" },
    "ProductImage": { "type": "image", "asset_id": "<uploaded_asset_id>" }
  }
}
```

The skill's Canva Connect API reference prescribes a response for each failure below.

**First failure: `AUTOFILL_FIELD_NOT_FOUND`.** A field name does not match the template. The fix is to call `GET /brand-templates/{id}` and re-read `dataset[].label`, where the template's autofill field labels are held.

**Second failure: `JOB_FAILED`.** Autofill, asset upload and export all run as asynchronous jobs, which Claude polls until `status == "success"`. This code says that such a job failed. Claude looks at `job.error.message` for the explanation. An oversized asset is named as a common cause, and the maximum file size for an upload is 100 MB.

**Third failure: `RATE_LIMIT_EXCEEDED`.** Too many requests have been sent; the hard limit is 100 requests per minute per token. If this is the first hit in the session, Claude waits 60 seconds and retries once. Should the error come back a second time in the same session, Claude does not retry. It stops generation and asks the owner how to proceed.